**Q: I copied plugin-dev's config-driven hook, and it looks to me like the script never touches `allowedPaths`. Am I reading that correctly?**

You are. The sample `.claude/my-plugin.local.json` for the Configuration-Driven Hooks pattern in the plugin-dev hook-development reference shows three keys:

```json
{
  "strictMode": true,
  "maxFileSize": 500000,
  "allowedPaths": ["/tmp", "/home/user/projects"]
}
```

`strictMode` is a boolean, `maxFileSize` is a number and `allowedPaths` is an array of paths. The accompanying Claude Code hook script reads only the first two:

```bash
strict_mode=$(jq -r '.strictMode // false' "$CONFIG_FILE")
max_file_size=$(jq -r '.maxFileSize // 1000000' "$CONFIG_FILE")
```

Since no line of the example reads `allowedPaths`, that key has no effect on the script as written.